A consultant is setting up a small third-party (3P) Claude Desktop deployment for an architecture studio. The studio wants its own name and a subtitle in the account menu and sidebar, plus history import, but it has no bootstrap server, and the consultant does not want to build one for three settings.

No server is needed for these keys. Claude Desktop v1.25927.0, released on 2026-08-04, changed `claudeAiImport`, `deploymentDisplayName`, and `deploymentDisplaySubtitle` to accept values from MDM (device management) and a local configuration file as well as from a bootstrap server. The consultant puts the studio's name in `deploymentDisplayName` and the optional subtitle in `deploymentDisplaySubtitle`, through either channel. `claudeAiImport` can go there too; history import itself was added in v1.28929.0 (2026-08-11), available when `claudeAiImport.enabled` is `true`.